Legacy ZDR is a form of Zero Data Retention that has real-time safeguards but no automated safety monitoring, the systems that look for misuse patterns across many requests. Once the API response is returned, Anthropic doesn't store the prompt or the response. The exception is where storage is needed to comply with law or to combat misuse.